Agentic search was the next step that the cyber defense company Vega named in its Claude customer case study. The feature lets AI agents execute complete multi-step threat hunts across an organization's entire security environment. In the same study, CTO Eli Rozen offered this advice: "Choose the right model for each task instead of defaulting to the largest model." He added: "Rigorously measure quality in production, and build durable platform capabilities that outlast any single foundation model."